No lookup table is needed to translate model names between the first-party Claude API and Claude Platform on AWS, because the identifiers are identical on both. A request for Claude Haiku 5.5 carries neither a Bedrock-style ARN nor an `anthropic.` prefix. It states `claude-haiku-5-5`, in the same way that `claude-fable-5-2`, `claude-sonnet-5-6` and `claude-opus-5-6` select their models through the `model` field.